To invoice clients, a freelance developer running a menu-proofreading service adds up the small price figure shown on each helper and prints the sum as the job's full cost.

That figure is `list_cost` on a session thread in Claude Managed Agents (`listCost` in the Java and PHP SDKs, `ListCost` in C# and Go). The proofreading job is a workflow run, one execution of an agent-written program that runs many agents, available through dynamic workflows in beta. Summing `list_cost` over the run's threads falls short of a full total for two reasons: it leaves out session runtime, and each thread's figure is rounded separately.

The developer should present that sum as partial. To measure the run's usage, add up the token counts in `usage` for the threads that carry its `workflow_run_id`. Claude Managed Agents pricing covers all of a session's charges.